An unfamiliar string can appear when Terraform reads an Anthropic plugin marketplace, because the API returns a value it does not yet name exactly as it is stored. The origin of a marketplace's Plugins, for instance, has the named values `directory`, `github`, `gitlab`, `manual` and `public_git`, yet another stored value would be passed through. This rule applies to `source`, `sync_status` and `default_installation_preference` on the Anthropic Terraform provider's `anthropic_beta_plugin_marketplace` data source.

```hcl
data "anthropic_beta_plugin_marketplace" "team" {
  marketplace_id = "marketplace_..."
}

output "origin" {
  value = data.anthropic_beta_plugin_marketplace.team.source
}
```